**Which Claude feature needs both the Anthropic API and a developer?**

Being a commercial customer on the Anthropic API, and having a developer build and enable the capability, are the current requirements for letting Claude operate a computer's interface. The feature behind these requirements is computer use, a beta capability of Anthropic's new Claude models. Someone who wants Claude to click and type on a screen but is not a commercial API customer does not have access to computer use at this time.